A copy editor for a student mathematics journal has two complaints about a submission. Every line of algebra is set on its own centered line, so nothing stands out, and the decisive step is justified only "by a well-known theorem".

Both points are covered by the style conventions in Anthropic's math-olympiad plugin, listed in `presentation_prompts.md` and lifted from the Aletheia samples that the file treats as its model. Display math, the kind set apart from the text, is for the equation that a step produces. Inline math is for the algebra that gets there. When a proof invokes a named result, it cites precisely, for example "(Jacquet–Piatetski-Shapiro–Shalika, 1981)", and not "by a well-known theorem". The editor can ask the author to move the intermediate algebra into the running text, display each step's resulting equation, and supply the exact citation.